An emptied progress update and an emptied call-ending late result get opposite treatment in the Claude Messages API's async tools. Once its `tool_reference` blocks are removed, the empty update is deleted, and if that empties the `user` message, the request waits for the call's next result. The empty call-ending result stays and gains brief text about how the call ended. Removed blocks never reach Claude. A first result differs: after the tool finishes, one final result holding only the blocks takes its place. These edits resolve the 400 error ``a `tool_result` that holds a `tool_reference` block``.